**`usage` versus `modelUsage` on stream-json results**

`usage` and `modelUsage` are two fields on stream-json results in the Claude Agent SDK for TypeScript, and version 0.3.223 documented how they differ. `usage` covers the main loop only and is reported per turn. `modelUsage` is cumulative and covers all query-pipeline calls. Of the two, `modelUsage` is the field meant for cost accounting.